A logistics company runs its shipment-tracking agent in several services: a Python prototype, a Java backend, a Go worker, a PHP portal and a C# desktop client. The lead engineer wants each one to limit how many rounds the agent can run, but copying the Python setting's name into the other codebases doesn't match what those SDKs expect.

All five use the beta tool runner, the Anthropic SDK helper that loops through Claude's tool calls automatically. Its optional iteration cap is the same concept everywhere, with a spelling that depends on the language. The general name, used in Python, is `max_iterations`. C# and PHP call it `maxIterations`. Java uses `.maxIterations()`, and Go uses `MaxIterations`.

Once the cap is set, the runner stops on reaching it. If Claude returns a message without a tool use first, the loop ends there.